**Montgomery County Food Bank: the setting for a Claude deployment**

Montgomery County Food Bank supplies food across Montgomery County, Texas, and is the subject of a Claude customer case study for Claude for Nonprofits. The case study puts the number of people in the county who face food insecurity at roughly 120,000. It describes Montgomery County as the fourth-fastest-growing county in the United States, where about one in six residents and one in four children experience food insecurity. During a government shutdown, the food bank served its neighbors more than 115,000 times in one month.

The organization meeting this need has a staff of 46. In the 12 months before the case study, those staff and more than 10,000 unique volunteers distributed over 12 million meals through partner agencies, mobile distributions and pantries.

Because 96% of donations go directly to programs, the budget leaves little room for anything other than food, yet non-food work kept accumulating in three places. In the warehouse, about 25% of inbound pounds were non-nutritious items, from paper goods to bicycles to pool floats, and staff and volunteers spent hours sorting them. In the fleet, drivers and operations personnel serving 96 partner agencies built up overtime because the food bank accepted every requested delivery time. In the office, donor, email and volunteer records sat in separate platforms with gaps between them.

Claude was put to work across the organization, in sourcing, fleet scheduling, donor stewardship and strategic planning. Two models divided that load: Claude Opus 5.5 handled most daily tasks, and Claude Fable 5.1 took on the hardest strategy and data problems.